# Questions about maintaining Claude Code instructions

**Can Claude find stale instructions for me?**
Yes. In a Claude Code session, `/doctor prompt-audit` has Claude inspect your instruction files. It flags things like files that contradict each other, mentions of commands or files that don't exist, and instructions that were written for older models.

**Will the audit rewrite my files?**
Not on its own. You receive a report containing findings and proposed edits, and your files stay as they are until you ask Claude to apply the changes.

**Does it look only at CLAUDE.md?**
The default scope is wider. Besides CLAUDE.md, it includes CLAUDE.local.md and AGENTS.md files, and under both `.claude/` and `~/.claude/` it includes rules, skills, commands, subagents, and output styles. Supplying a path restricts it to one file or directory, as in `/doctor prompt-audit .claude/skills/deploy`.

**Why is the audit unavailable for me?**
Check two things. The command needs Claude Code v2.1.283 or later. It also depends on the bundled `/claude-api` skill, so turning that skill off in `skillOverrides`, or with `disableBundledSkills`, makes the audit unavailable.

**I split my long CLAUDE.md into imported files. Why didn't context use drop?**
Files brought in with `@path` imports load together with the CLAUDE.md that imports them, so the same text still enters the context. Imports make a long file easier to organize but no cheaper. To reduce the cost, move instructions that concern only part of the codebase into path-scoped rules in `.claude/rules/`, which load only when Claude works with files that match.